**The tres-report-analyzer skill: purpose and workflow**

The TRES Finance plugin for Claude Code, kept in the GitHub repository anthropics/claude-plugins-community, covers blockchain accounting workflows, ledger management and transaction analysis. One of its skills, tres-report-analyzer, reads reports exported from TRES Finance as XLSX spreadsheets and produces an automatic findings summary that highlights anomalies, key metrics and action items. The skill states its goal as saving users hours of manual spreadsheet review by bringing up anomalies, failed checks, large movements and key metrics.

Two kinds of request are meant to trigger it. In the first, a user uploads a .xlsx file that came from TRES Finance and asks Claude to "analyze", "summarize", "review", "check", "audit", "look at" or "walk me through" the report, or asks "what does this show", "any issues" or "anything interesting". In the second, a user uploads an Excel file and mentions TRES, reconciliation, balances, transactions, cost basis, roll forward or ERP sync.

Once triggered, the skill lays out three steps for Claude:

1. Work out which TRES report the file is, using its tab names and column headers.
2. Run an analysis script that carries out checks specific to that report.
3. Present the findings as a structured summary that puts the most important items first.

The skill's main file gives the general pattern of what to examine in each family of reports. The detailed checklist for every report type sits in a separate file, `references/analysis-playbook.md`, which the skill tells Claude to read during the analysis step.